**Q: An older tutorial taught me that a cached token on Claude costs a tenth of a normal input token. Can I still repeat that in our team wiki?**

Only for some models. On Claude Platform, the price of a cache read (reading a prompt prefix from the prompt cache) is a multiple of the base input price, and the multiple depends on the model:

- **0.025x:** Claude Fable 5.2, Claude Mythos 5.2, Claude Fable 5.1 and Claude Mythos 5.1
- **0.05x:** Claude Opus 5.6, Claude Opus 5.5, Claude Sonnet 5.6 and Claude Sonnet 5.5
- **0.1x, the standard multiplier:** all remaining models, including Claude Fable 5, Claude Opus 5, Claude Sonnet 5 and both Haiku models

Your wiki should give the multiplier per model version, because one figure can't cover them all.